Every month, Tomás in finance operations copies Claude Code figures from a web page into a spreadsheet so that each developer's cost can be charged to the right department. He would rather have a script fetch the numbers.

Anthropic offers programmatic reporting, meaning per-user Claude Code usage and cost data delivered over an API. Which API to call depends on how the company gets Claude Code. An organization on Claude Enterprise uses the Enterprise Analytics API. An organization that runs Claude Code through Claude Console uses the Claude Code Analytics API. Tomás's employer has an Enterprise plan, so the Enterprise Analytics API is the one his script should read from. Had the company been billed through Claude Console, the Claude Code Analytics API would be the match.